Batched and direct Claude requests recover differently when Anthropic loses its connection to your customer-managed encryption key (CMEK). Work submitted through the Message Batches API is attempted again on your behalf, stopping once the key becomes available or the batch reaches its expiry. A direct Messages API call is yours to send again. Your client can recognize this retryable failure by its 503 error and the code `cmek_key_unreachable`.